Printing the ID of every message batch takes more than one page of results when the list is long, because list methods in the Claude API are paginated. The Anthropic PHP SDK fetches successive pages for you, at the cost of additional network requests. If the page already in hand is enough, loop over `$page->getItems()`. For that page plus all that follow, use the auto-paginating iterator `$page->pagingEachItem()`:

```php
$client = new Client();

$page = $client->beta->messages->batches->list(limit: 20);

foreach ($page->pagingEachItem() as $item) {
    echo $item->id, PHP_EOL;
}
```